**I'm writing a capacity plan. Can I list the Claude API's published limits as throughput Anthropic commits to delivering?**

List them as ceilings. The documented Claude API limits, spend limits and rate limits alike, represent maximum allowed usage, and they are not guaranteed minimums. A rate limit tells you the most your organization is permitted to send over a period, which is a different statement from a promise that this amount is always available. The limits have two stated intentions: to reduce unintentional overspend, and to ensure that resources are distributed fairly among users. In your plan, wording such as "up to" describes them accurately, while "at least" does not.